**Q: My MCP client has a client ID and secret that I set up by hand with one provider. I assumed I could save them once and reuse them for any server the user adds. Is that OK?**

No. What you have is pre-registration: in Model Context Protocol (MCP) authorization, the client ID, and credentials if they're needed, are set up in advance. They can be built into the client or entered by the user.

Those credentials belong to the authorization server that issued them. Your client must store them by `issuer`, the identifier from the authorization server's metadata, such as `https://auth.your-server.com`. It must never use them with a different authorization server. If the user adds an MCP server that trusts another authorization server, your client needs another way to identify itself there, such as a Client ID Metadata Document.